**A conversation about a ranked Claude API cost plan**

Two engineers were reading a shortlist of cost levers for their Claude API agent loop, ordered by savings ceiling, meaning the most each lever could save.

*"A model change ranks first. Shouldn't we ship it first?"*

"The list is sorted by ceiling, and that is all the order means. Free wins, which lower spend without lowering output quality, are applied first, starting with prompt caching. Tradeoffs such as effort and model choice exchange cost for intelligence, so they come last however high they rank."

*"Why is that entry a range instead of one number?"*

"It comes from taking the tradeoff curves Anthropic publishes on the Cost Optimization page and applying them to the places where our spend is concentrated. Until our eval runs, we don't know what a cheaper model or lower effort costs us in quality, so the estimate is carried as a range."

*"The caching row looks large. How do I know it isn't inflated?"*

"Check it against Anthropic's published range for agent loops, which is a several-fold cost reduction at high cache hit rates. The current figures are on the Cost Optimization page. An estimate well outside that range needs rechecking."

*"Can I report these totals to finance as savings?"*

"Report them as planning numbers. A result is what we measure when we validate a change on our own workload, one change at a time against the eval, keeping or reverting it. Those runs spend real API money, so we get approval for them before we start."